**How to write a new tool helper for the Anthropic Python SDK**

These steps apply the rules in CLAUDE.md, the contributor guide in anthropics/anthropic-sdk-python, to a helper that reads files and retries failed work.

1. **Shape the classes.** A base class is named `BaseX`, in the manner of `BaseClient` or `BaseAPIResponse`, never `XBase`. Mark abstract members with `@abstractmethod` and don't raise `NotImplementedError` in the body. If the class is public, declare attribute types above `__init__`. An internal class can just assign them in `__init__`, and an internal constructor with several arguments is keyword-only so that positions can't be swapped.

2. **Annotate in modern syntax.** Write `X | None` and `X | Y`, use builtin generics such as `tuple[int, ...]` and `type[T]`, and take `Callable`, `Mapping` and the other ABCs from `collections.abc`. Leave older code nearby unconverted. These two attributes from the guide's `RetryConfig` example show the style:

   ```python
   timeout: float | None = None

   retry_on: tuple[type[Exception], ...] = TRANSIENT_ERRORS
   ```

3. **Handle files carefully.** Go through `_secure_fs.py` and read and write exact bytes. When the path is async, hand blocking work to a thread using `run_sync`.

4. **Skip checks that belong to the API.** The server rejects bad media types and lengths. Add a client-side cap only when the client needs it for its own safety, make it configurable like `AgentToolContext.max_image_base64_bytes`, and let nothing but `None` turn it off.

5. **Retry narrowly.** The loop catches `TRANSIENT_ERRORS` from `lib/_retry.py`. A handler for `Exception` would retry programming errors too.